"Enforce every limit on the resulting state rather than the request, and serialize writes per session" is a general rule in Anthropic's "A guide to the anatomy of effective commerce agents" (September 2, 2026). The guide's reason is that an agent will retry, rephrase, and parallelize in ways a human clicking a button never did. A purchase cap is therefore checked on the cart line as it would be after the write, so a second "add two more" can't stack past it. Cart writes for one session are serialized so parallel tool calls in a single turn can't combine to exceed the cap.